**My cancel handler fires off a Claude API request just to deliver the `failed` result. A teammate calls that wasteful. Who's right?**

Your teammate, provided you've stopped working on that conversation. To end an async tool call (one whose latest result says `running`), it's enough to write the `failed` result into `messages`. It takes effect the next time you send the conversation, so no dedicated request is needed.

The case differs when the conversation carries on and you're ending just one call: then the result goes out in your next request. One exception needs care. If Claude's last response contains a server tool call or an MCP connector call that has no result, follow the separate rules for requests with server tools in them.